Gateways and proxies that inspect nothing but `X-Api-Key` can cause 401 errors on Claude API traffic, and the remedy is to make them read the `Authorization` header. The reason lies in where the client places the key. Apart from Microsoft Foundry clients, it goes into `Authorization: Bearer` for every SDK and `ant` release that sends API version `2026-10-21` by default.